**When a customer brings its own bucket and key for EFS**

*One of our customers wants its own bucket and key with Enterprise Frontier Safeguards, and their infrastructure people are keen to start building today. We're on Claude Platform on AWS. Should I let them create the bucket while I sort out the details?*

Ask them to wait. On Claude Platform on AWS, the steps for setting up a customer's own bucket and key for Enterprise Frontier Safeguards (EFS) come from your Anthropic account team. Request those steps before the customer creates anything, whether that's the bucket or the key. The same order applies on Claude Models on Google Cloud (Anthropic managed): you ask the account team for the steps, and the customer starts creating resources after that.